**Q: So I'd make one Claude API call for sentiment, a second for tags and a third for the category, right? That feels like a lot of requests per review.**

One call is enough. With structured outputs, where Claude's response follows a JSON schema sent with the request, the schema can hold several fields, and they all come back in a single JSON response. This Python SDK request gets four attributes at once:

```python
from pydantic import BaseModel

client = Anthropic()


class Classification(BaseModel):
    category: str
    confidence: float
    tags: list[str]
    sentiment: str


response = client.messages.parse(
    model="claude-opus-5-6",
    max_tokens=1024,
    output_format=Classification,
    messages=[{"role": "user", "content": "Classify this feedback: Great product, but the delivery was slow."}],
)
```

The category, the confidence score, the tags and the sentiment are all available together in `response.parsed_output`.